Owen codes on a commuter train where the signal drops in tunnels. He has Claude Code's MCP discovery cache on, yet after one launch in a dead zone, the next launch connects to his remote server at startup instead of using the cached entry.

At a start where an entry is older than `MCP_DISCOVERY_CACHE_TTL_S` (default 900 seconds), Claude Code refreshes it in the background. `MCP_DISCOVERY_CACHE_STRIKES` sets how many refreshes in a row can fail before Claude Code discards the entry and connects the server at the next start. The default is 1, so a single tunnel is enough. Raising it suits a connection that drops occasionally:

```bash
export MCP_DISCOVERY_CACHE_STRIKES=3
claude
```

The variable requires Claude Code v2.1.238 or later. An entry older than `MCP_DISCOVERY_CACHE_MAX_STALE_S` (4 hours by default) is still discarded.